**How do I change what Claude flags in our pull requests?**

*Claude Code Review keeps raising the same kind of comment, and replying each time is getting old. Is there somewhere to tell it what we care about?*

Yes. Claude Code Review, the managed service that reviews GitHub pull requests, is customized with two files, `REVIEW.md` and `CLAUDE.md`. They change what Claude flags in a repository's pull requests. When the same kind of finding keeps coming back, ask a maintainer to add a rule to `REVIEW.md`. Replying to a comment works at the level of that finding: the thread stays open, and the next review reads your reply and can resolve the thread or post one follow-up reply.